# Design note: a detail page for Claude API external keys on Google Cloud

**Goal.** An internal admin tool shows one CMEK (customer-managed encryption key) external key config at a time. Our organization uses Claude on Google Cloud (Anthropic managed).

**Data source.** The page calls Get External Key, a beta organization endpoint of the Claude API that returns a `BetaExternalKey` object. On this platform the API path is appended to a `claude.googleapis.com` prefix that names the project, and the Bearer token is a gcloud access token:

```bash
curl https://claude.googleapis.com/v1/projects/$ANTHROPIC_GOOGLE_CLOUD_PROJECT/locations/global/claudeOrganization/invoke/v1/organizations/external_keys/$EXTERNAL_KEY_ID \
    -H 'anthropic-version: 2026-10-21' \
    -H "Authorization: Bearer $(gcloud auth application-default print-access-token)"
```

**Decision 1: place the page under the organization.** Configs are scoped to the organization, and workspaces attach to them. The tool's navigation therefore lists external keys at the organization level, and workspace pages link to them.

**Decision 2: present provider settings as fixed for referenced configs.** After any workspace references a config, its provider fields are effectively immutable, since data that was already encrypted cannot be decrypted without the config. The page shows those settings as plain text with a short note that gives this reason.

**Decision 3: build the header from three fields.** Anthropic's sample response has `display_name` set to `"prod-us-key"`, `geo` set to `"us"`, and `attachment` set to `{"type": "attached"}`. The title uses `display_name`, and two badges show `geo` and `attachment.type`. Because `attachment` is an object and not a string, the parser reads its `type` member. The badges print whatever value arrives, as those values come from one example response.